Opus performs the best at visualization tasks in Claude. That matters for custom visuals, the diagrams, charts and interactive visuals Claude builds inline in a response: when the goal is something complex, choosing a more intelligent model is recommended. Custom visuals are in beta on web and desktop, in chat and Cowork, and their quality and complexity will vary.